**Why did Anthropic bother adding a Bluetooth API to the Claude desktop apps?**

Anthropic gives its reason in the README of the GitHub repository anthropics/claude-desktop-buddy: "We've been impressed by the creativity of the maker community around Claude - providing a lightweight, opt-in API is our way of making it easier to build fun little hardware devices that integrate with Claude."

The API in question runs over BLE (Bluetooth Low Energy) and lets Claude for macOS and Windows connect Claude Cowork and Claude Code to maker hardware. It is available only when the desktop apps are in developer mode, and it isn't an officially supported product feature.